Ripple, an early access customer of Claude Managed Agents for Amazon Bedrock, said it is integrating AI agents into its engineering workflows to accelerate software development while maintaining control over security and approvals. With the service, Ripple said, "we were able to move from initial testing to running scheduled release and post-deployment review agents in a matter of days."